**Porting Claude API code to Bedrock: what changes and what stays?**

*Our service already talks to the Claude API, but purchasing wants the spend on our AWS bill. A colleague says Bedrock means learning an entirely different request schema. True?*

Your colleague is likely thinking of the `InvokeModel` and `Converse` APIs, which live on a separate Bedrock endpoint called `bedrock-runtime`. Claude in Amazon Bedrock works differently. It exposes the Messages API at the path `/anthropic/v1/messages` on the `bedrock-mantle` endpoint, and it uses the Messages API shape you already know from the Claude API. What moves over to AWS is everything around the request: authentication, billing and security boundaries are all AWS-native.